Band tees growing 12% month-over-month for 3 months and vintage accessories declining 8% month-over-month are the two trend lines in a sample vintage boutique's sales summary. Above them sit the overall revenue figure and a ranking of categories by earnings and percentage share: leather jackets first, 90s band tees second (USD 12,400 / 18%), high-waisted denim third (USD 9,800 / 14%), and hats as the weakest seller. This is how sales data is condensed before any recommendation in the retail boutique example for the content-strategy skill of Anthropic's Small Business plugin.